An airline's platform team keeps all of its storage in one AWS account, but it signed up for Claude from a different one. While preparing an internal maintenance-manual search tool, an engineer sees the sign-up account's number already filled into a form and assumes that the bucket has to live there.

The value is only a prefilled default. When you connect customer-owned storage (your own bucket) for Enterprise Frontier Safeguards (EFS), a beta feature on Claude Platform on AWS, the Claude Console's **Connect storage** dialog fills **AWS account ID** with the ID of the account where you signed up. To create the bucket in another AWS account, replace that ID with the one you want.

The engineer opens the Data retention page, selects **Organization**, and enters the storage account's ID in the dialog. Workspaces can use the bucket once **Test setup** passes, so that test has to succeed before a workspace can use it.